**The auxi plugin's tools for Claude, compared by name**

The Claude marketplace listing for auxi, a plugin through which Claude works in an open PowerPoint presentation, names its tools in alphabetical order and does not describe them one by one. Sorting the names by the words they contain gives three groups, which can be compared with the tasks that the listing describes. The grouping below is a reading aid based on the names.

**Names with the Darwin prefix.** This is the largest group, with ten tools: `darwin_add_slides`, `darwin_fill_slides`, `darwin_generate_slides`, `darwin_image_to_slide`, `darwin_pdf_to_powerpoint`, `darwin_rebrand`, `darwin_resize`, `darwin_sanitise`, `darwin_summarise` and `darwin_translate`. The listing mentions Darwin in its description as well, where it says that the plugin can be used to "Review a deck's storyline and draft new slides with Darwin." Two of the names use British spelling: `darwin_sanitise` and `darwin_summarise`.

**Names about checks, fonts, colors and themes.** Seven tools belong here. Three refer to checking (`brand_check`, `checker_scan`, `checker_fix`), one to fonts (`change_fonts`), two to colors (`edit_colors`, `get_presentation_colors`) and one to the theme (`get_theme_info`).

**Names about assets, bios and tombstones, plus two others.** Five tools refer to these kinds of content: `get_asset_folders`, `get_bio_filters`, `get_tombstone_filters`, `insert_asset` and `insert_bios`. The remaining two, `executive_summary` and `find_features`, fit none of the patterns above.

Only the first group shares a common prefix. In the second and third groups, several names begin with a verb such as `get`, `insert`, `change`, `edit` or `find`.